# A conversation about concurrent edits to one Managed Agents agent

Two engineers were building an internal editor for agents in Claude Managed Agents (beta), using the Python SDK. An agent is a versioned configuration, and its `version` number rises when an update changes it.

**Priya:** Our save button runs this call. Why does it pass `version`?

```python
updated_agent = client.beta.agents.update(
    agent.id,
    version=agent.version,
    system="You are a helpful coding agent. Always write tests.",
)

print(f"New version: {updated_agent.version}")
```

**Tom:** It makes the update conditional. The number has to be at least 1 and equal to the agent's current version. If someone changed the agent after we read it, we get a 409.

**Priya:** Suppose the other person saved the very same prompt. Then there's nothing to conflict with.

**Tom:** It still returns 409. A stale `version` fails even when the fields already match what's stored. We reread the agent and retry.

**Priya:** And if we drop the argument?

```python
unconditional_agent = client.beta.agents.update(
    agent.id,
    description="Writes and reviews code.",
)
```

**Tom:** Then it applies whatever the current version is. When two concurrent updates set the same field or the same `metadata` key, the later value is kept, and neither caller sees an error.

**Priya:** So unconditional calls never fail from contention?

**Tom:** They can. Too many writes reaching the agent at once can make a request fail with a 429.

**Priya:** Which one do we ship?

**Tom:** The first. Supplying `version` is the recommended default for interactive callers like our editor. Leaving it out suits a declarative apply loop that owns the agent, for instance a CI job syncing checked-in agent definitions.